A salesperson at a white-label chatbot studio has a draft order form with a checkbox: "no data kept." The developer behind the Claude API integration has to say whether the box can ship, and whether leaving it unchecked involves any extra agreement.

The unchecked case is simple: a platform doesn't need the zero data retention (ZDR) terms to offer any Claude model with standard data retention.

The checked case may have to wait. On certain models, terms must be in place before a platform offers end customers ZDR in promptable offerings. Customers who get ZDR on certain models also require Claude Platform user profiles, the records that let Anthropic tell one end customer's requests apart from others'.

The developer sends the studio's model list to its Anthropic account team and asks two things: whether this applies to those models, and by what date user profiles must be set up.